**Claude Code is already in `bypassPermissions` mode, yet it still stops to ask before a risky `rm`. I assumed bypass meant no prompts at all?**

Bypass mode keeps a safety prompt for dangerous `rm` commands. Claude Code v2.1.311 or later lets you remove it with `CLAUDE_CODE_EVEN_MORE_DANGEROUSLY_SKIP_PERMISSIONS=1`, after which those commands run unprompted in `bypassPermissions` mode. You would be giving up a check on destructive deletes, so weigh that first. Even with the variable set, there are cases in which the prompt stays on.

Placement matters: an `env` block in a settings file won't work, since Claude Code ignores the variable there. It has to exist in the environment that launches Claude Code:

```bash
export CLAUDE_CODE_EVEN_MORE_DANGEROUSLY_SKIP_PERMISSIONS=1
```